# How to test a plugin locally in Claude Code

A plugin is a folder that packages skills, MCP connectors, commands, and agents so that people add them together. Claude Code can load one directly from your working copy, so you can try it before pushing anything. These steps use an example plugin, `expense-reports`, which has a skill named `file-expense` and a remote MCP server entry named `expenses`.

**1. Start a session with the plugin loaded.** Go to the folder that contains `expense-reports` and pass the plugin's path to `--plugin-dir`:

```bash
claude --plugin-dir ./expense-reports
```

**2. Look for the skill.** A plugin's skill appears as the plugin name and the skill name joined by a colon. Here that is `/expense-reports:file-expense`.

**3. Check the connector, if the plugin has one.** Enter `/mcp` to see the server's connection state. The example's `.mcp.json` points at `https://mcp.example.com/mcp`, a placeholder address with no server behind it, so `expenses` shows as failed. When the skill calls the server's tools, Claude reports that it can't reach the server. Replace the URL with your own server's address, or leave `.mcp.json` out.

**4. Trigger the skill the way a user would.** Claude decides when to load a skill from the `description` line in its `SKILL.md`. The example's line reads:

```markdown
description: File an expense report. Use when the user mentions a receipt, reimbursement, or expense, or asks to submit spending for approval.
```

Describe one of those situations in the session, for instance by saying that you have a receipt you want reimbursed.